**Q: We keep a plugin in a local marketplace and it loads in place. After updating Claude Code, edits to it started behaving like edits to `.git`. Expected?**

Yes, on Claude Code v2.1.339 or later. The folder of an enabled plugin that loads in place from a local marketplace is a protected path, one of the locations for which each permission mode has its own write rule. When you start Claude Code inside that folder, the protection covers the plugin's components.

Writes are prompted in `default` and `acceptEdits`, routed to the classifier in `auto`, denied in `dontAsk`, and allowed in `bypassPermissions`. `plan` mode adds one wrinkle: when it routes protected-path writes to the classifier, an edit to the plugin's files can prompt you instead.